**Code review: Python helpers for a Claude RAG evaluation**

The submitted Python code supports a Retrieval Augmented Generation pipeline modeled on the Claude Cookbook's RAG guide of July 2, 2024, whose recorded run used Claude 3 Haiku to generate answers and Claude 3.5 Sonnet to judge them.

```python
import numpy as np

def similarity(a, b):
    return np.dot(a, b) / (np.linalg.norm(a) * np.linalg.norm(b))

def passed(verdict):
    return "correct" in verdict
```

**Comment 1: `similarity`.** The function computes cosine similarity between two Voyage AI embeddings, and it works. According to a reference answer in the guide's evaluation set, Voyage vectors are normalized to length 1, which makes the dot product equivalent. The division can go.

**Comment 2: `passed`.** This is a bug. The judge compares the Generated Answer with the reference Correct Answer and replies inside `<content>` tags, giving an `<explanation>` and then `<is_correct>true</is_correct>` or `<is_correct>false</is_correct>`. The substring "correct" occurs in both outcomes, since it is part of the tag name, so every answer would pass. Match the whole tag.

```python
def similarity(a, b):
    return np.dot(a, b)

def passed(verdict):
    return "<is_correct>true</is_correct>" in verdict
```

**Comment 3: tests.** Add fixtures for the failures that the bug would hide. In the recorded run, Claude 3.5 Sonnet rejected an answer that listed Canada and Europe and left out the United States, because one of three regions was a critical omission. It also rejected an answer describing true Claude capabilities that differed from those named in the reference. Both fixtures should make `passed` return `False`.